A research engineer starts a sandboxed session on her Windows workstation while one volume is unreachable. The session opens normally, but she wants to know whether any old read access was left behind.

Anthropic Sandbox Runtime (Windows alpha) may refresh the profile read grant during `initialize()` to take away access a newer release no longer gives. If that run finishes but cannot remove some entries, because access was denied or a volume was unreachable, the session still starts. She checks two calls. `getWindowsProfileReadWarnings()` lists each affected path as `profile_stale_allow`, and `getWindowsProfileReadRefresh()` returns the result of the run.

The warning deserves attention: a path it lists may remain readable to sandboxed commands until its entry is removed. It reappears at every start until the entry is gone.